**Office hours: a platform team asks about reaching the Claude API from Google Cloud**

*We run on several Google Cloud products. Which ones can use Workload Identity Federation (WIF)?*

WIF lets a workload exchange an identity token from its own platform for a short-lived Claude API access token. On Google Cloud, the requirement is that the environment can reach the instance metadata server, which hands out a Google-signed identity token for the attached service account. Cloud Run, Cloud Functions, App Engine, Compute Engine (GCE), and Google Kubernetes Engine (GKE) with Workload Identity all meet it.

*One of our services uses Claude Models on Google Cloud (Anthropic managed). Does it need federation too?*

No. That service authenticates with Google Cloud credentials, and the WIF setup does not apply to it. Federation is for workloads that call the Claude API.

*What do we configure in Google Cloud so that Anthropic can check our tokens?*

Nothing extra. The tokens name `https://accounts.google.com` as their issuer, and Anthropic validates them directly by means of standard OpenID Connect (OIDC) discovery.

*What must exist before we begin?*

You need a Google Cloud project in which the workload is running on one of the five environments above, with a user-managed Google service account attached. The person doing the Anthropic half needs permission in the Claude Console to create service accounts, federation issuers, and federation rules for your Anthropic organization. Someone who can create only some of those three resource types lacks the full set of permissions.